Going from a set of notes or a document to a finished slide deck, then exporting it either as an editable PowerPoint file or as a PDF, is a workflow available inside Claude through a marketplace plugin. That plugin is Plus AI MCP. It builds the deck as a native PowerPoint presentation, using the PPTX format, from the material the user supplies.